Ingrid, a data engineer at a retail chain, wrote a loader that treats the Workspace roster reply as a plain list. It crashes on the first run because the reply is an object with named fields.

The Claude API's List Workspace Members endpoint (a beta organization endpoint, called with `GET /v1/organizations/workspaces/{workspace_id}/members`) wraps its results in an object with four top-level fields. The members themselves are in `data`, an array of `BetaWorkspaceMember` objects. The other three, `first_id`, `has_more` and `last_id`, support paging. An example 200 response:

```json
{
  "data": [
    {
      "type": "workspace_member",
      "user_id": "user_01WxYzAbCdEfGhJkMnPqRsTu",
      "workspace_id": "wrkspc_01AbCdEfGhJkLmNpQrStUvWx",
      "workspace_role": "workspace_admin"
    }
  ],
  "first_id": "first_id",
  "has_more": true,
  "last_id": "last_id"
}
```

Ingrid changes the loader to iterate over `data` and to allow null in `first_id` and `last_id`, since each is a string or null.